**`This write was blocked because the path is spelled in a form that cannot be safely resolved`**

This Claude Code error comes from the worktree-isolation guard, which keeps writes in a worktree-isolated session or subagent from reaching the shared checkout. It appears when the guard can't resolve a path to one verifiable location. Examples include a symlink storing a raw dot segment, a network-share or device-namespace shape, and an unreadable ancestor directory. Usually you don't need to act: Claude receives the full message as a tool error and retries with the direct, symlink-free path.